Deletion by the developer is what ends the storage of an agent transcript on Claude Platform; until then the transcript persists. A team that starts many agent runs therefore keeps their transcripts until it deletes them. The behavior comes from the resource that runs the agent in its sandbox, the session in Claude Managed Agents (beta), which is a stateful resource.